**Q: I'm new to all this and want to try the Salesforce Development plugin with Claude Code. What do I need on my machine, and what order do I do things in?**

Start by installing three prerequisites: the Salesforce CLI, Node.js LTS and Python 3.8+. Next, authorize your Salesforce org with this command:

```
sf org login web
```

Then install the Salesforce Development plugin and open a Salesforce DX project in Claude Code. At that point the plugin auto-detects your environment and injects org context, and you can type a request in natural language. One prompt that the plugin's listing suggests is "Create an Apex service class to handle Account territory assignments".